"Where is the button?" asks a bakery owner. He has a Claude artifact that works out ingredient quantities for large orders, and a friend told him it can be turned into a standalone program on the shop's Windows computer. He has looked through his computer's settings and found nothing.

The control is in the artifact's own menu. In Claude Desktop, he opens the menu for that artifact and selects "Install as app." The artifact is then installed as a desktop app with an icon and window of its own. The same step applies on a Mac.

Installing artifacts as apps is a beta feature, which Anthropic's Claude changelog described on November 24, 2026 as rolling out.